**Q: We've got several `/claude-api hillclimb` efforts going in parallel, each with its own folder and report. Do I have to hand-write a landing page to get between them?**

Not if the full viewer is installed. Each effort is a flow, stored in its own directory under `.claude/hillclimb/`. Give `build-report.mjs` the `--index` flag and the parent directory:

```
build-report.mjs --index .claude/hillclimb/
```

This writes an `index.html` that links every child flow's report. The script runs with `node` or `bun` and sits at `shared/evals/report/build-report.mjs` relative to the claude-api skill's base directory. Index generation is a full-viewer feature, so `build-report-lite.mjs` won't produce the page.